Two jobs at a second-hand clothing marketplace call Claude. One tags listings by garment type on Claude Sonnet 4.6 with randomness turned down, so that similar photos and descriptions get similar tags. The other writes seller tips on a newer model from Claude 4.7 onward. The team wants to know which job to retest hardest when moving to Claude API version `2026-10-21`.

That version rejects `temperature`, `top_p` and `top_k` with a 400 error, so both jobs must drop them and sample with the defaults. The effect differs by model. Claude 4.7 and later models already accept only the default values, so the seller-tips job samples as it did before. Claude Sonnet 4.6 accepts other values, which means the tagger's lowered `temperature` was doing something, and its consistency effect disappears on removal. No other setting replaces it, so the tagger is the job to retest.